**Offline installation and endpoint security software**

Offline installation is the path for installing Claude Desktop on third-party (3P), the standard app with a managed configuration for third-party inference, on devices that can't reach `downloads.claude.ai`. Endpoint security software is a separate matter to review during the install: on devices that run binary-authorization or EDR software, Claude Desktop has programs that need to be allowed.